Intuit QuickBooks in Claude, a plugin available in the United States on web and desktop, helps bring transactions in once the QuickBooks account is connected. The user can ask Claude to help connect bank accounts and cards. Sales can also be brought in from services like Shopify, PayPal, Stripe, and Square. Some features of the plugin depend on the user's QuickBooks plan.